Deterministic success criteria, for instance a count of passing tests or a score to clear, work especially well for iterative tasks in Claude Code, according to the Claude Code team. The reason is that Claude is relieved of judging "good enough" and quitting early: an evaluator model tests the stated condition at every attempt to stop and returns Claude to the task until the condition holds or the user's turn limit is hit. The command providing this mechanism is `/goal`, shown here with a Lighthouse threshold of 90 and a five-try cap:

```
/goal get the homepage Lighthouse score to 90 or above, stop after 5 tries.
```